The platform guide called "Set up your organization" walks a company that serves Claude to customers through its Enterprise Frontier Safeguards (EFS) organization setup. Three items make up the work: the terms, the bucket, and the workspaces. The company completes this setup once. EFS is in beta. A company that doesn't serve Claude to customers uses a different guide, "Set up Enterprise Frontier Safeguards on Claude Platform".